**How do I list the dreams in my Claude Managed Agents workspace? A few older ones seem to be missing.**

Use the list method. In the Python SDK:

```python
for listed_dream in client.beta.dreams.list(limit=20):
    print(listed_dream.id, listed_dream.status)
```

Dreams are the research-preview jobs that rebuild memory stores from past sessions. The list covers the workspace's non-archived dreams, ordered newest first. Pagination uses `limit`, which defaults to 20 and tops out at 100, together with the `page` cursor.

If the missing ones were archived, the default filter is hiding them. Set `include_archived` to `true` and they appear. That parameter is `includeArchived` in Java and PHP, and `IncludeArchived` in C# and Go.